Suppose a script must create federation rules, manage service accounts or federation issuers, or invite a member to a Claude Console organization. A key won't cover that work on Claude Platform's Admin API. The first three endpoint groups accept nothing but an access token with the `org:admin` scope, and sensitive actions in a Claude Console organization, invitations among them, require that token by default. Outside those exceptions, the Admin API also accepts a Console Admin API key, or a personal or service account key scoped to the organization.